**We're putting our authorization server behind an MCP tunnel for Claude auto-connect. I assumed we could block all its outbound traffic. Is that OK?**

No, it needs some outbound HTTPS. In Enterprise Managed Auth (auto-connect, on Claude Team and Enterprise plans), Claude presents a signed JWT called an identity assertion, and your authorization server verifies the signature with the issuer's keys. It has to reach that issuer to fetch them.

Allow outbound HTTPS from the authorization server to:

- The issuer, for keys. That is `identity.anthropic.com` for Claude-issued assertions, or your identity provider for assertions that it issues.
- `claude.ai`, if the authorization server uses Claude's Client ID Metadata Document to register Claude as a client.